The `--client-secret` flag in Claude Code sets a Model Context Protocol (MCP) server's OAuth client secret, and the secret can be set only when you add the server. Authenticating with `claude mcp login` or from `/mcp` uses the stored secret, with no prompt and without reading `MCP_CLIENT_SECRET`. To add or change it later, remove the server first:

```bash
claude mcp remove <name>
```

Then add it again with `--client-secret` and the same `--scope`.